**Letting Claude's Google API calls through a perimeter**

*Q: Our bucket lives in a project behind VPC Service Controls, and I'd like Claude Tag's Google Cloud identity connection to read it. I'm unsure which project and identity go in the ingress rule.*

Use the project that holds the resource, which here is the bucket's project, and the API that Claude calls, such as `storage.googleapis.com`. The identity depends on the connection. Allow the service account if the connection names one, and allow the federated identity if it doesn't. Set the source to any, an access level of `*`.

The identity's IAM roles still decide what it can read or change. Because the rule admits the identity from any network, the perimeter doesn't stop someone who steals its credentials, so don't create keys for the service account.